Writing API calls or SQL is not the only way to get an answer from Kpler's maritime and commodities data. A person can instead phrase the question in plain English and ask Claude, which reads the data through a read-only connection. The plugin that provides this is the Kpler MCP connector in the Claude marketplace.